**Sample project for Claude controlling a desktop**

*Hackathon this weekend. Is there something I can clone to see Claude click around a screen, or must I wire it all up from zero?*

Clone Anthropic's reference implementation for computer use, the Claude API tool that gives Claude screenshots plus mouse and keyboard control. It lives at `github.com/anthropics/claude-quickstarts/tree/main/computer-use-demo` and includes all of the components needed to have Claude use a computer.

The project is meant to help you get started, and using it is optional. If your needs differ later, you can build your own environment instead. That route takes a virtualized or containerized environment, an implementation of the tool's actions, an agent loop that calls the Claude API, and an API or UI that accepts user input to start the loop.